**`claude-sonnet-5-6` and `claude-sonnet-5-5` compared as executors**

`claude-sonnet-5-6` and `claude-sonnet-5-5`, used as the executor (request `model`) with the Claude API's advisor tool (beta), have ten advisors in common: the Mythos and Fable models in versions 5.2, 5.1 and 5, `claude-opus-5-6`, `claude-opus-5-5`, `claude-opus-5` and `claude-sonnet-5-6`. They differ in one entry, since only `claude-sonnet-5-5` accepts `claude-sonnet-5-5` as advisor. That executor returns a 400 for Claude Opus 4.8, Opus 4.7, Opus 4.6, Sonnet 5 and Sonnet 4.6 advisors. A `claude-opus-5-6` advisor also returns a 400 if the organization doesn't meet its data retention requirement.